# Code review: adding a forecast tool with the Python Claude Agent SDK

**Submitted change.** A new custom tool, meaning a function Claude can call, should treat `hours` as optional:

```python
@tool(
    "get_precipitation_chance",
    "Get the hourly precipitation probability for a location",
    {"latitude": float, "longitude": float, "hours": int},
)
async def get_precipitation_chance(args):
    hours = args["hours"]
```

**Comment 1: the schema makes `hours` mandatory.** The simple dict form of `@tool` requires every key. Switch to a full JSON Schema, which can also bound the value from 1 to 24, and omit `hours` from `required` so Claude can skip it:

```python
{
    "type": "object",
    "properties": {
        "latitude": {"type": "number"},
        "longitude": {"type": "number"},
        "hours": {
            "type": "integer",
            "minimum": 1,
            "maximum": 24,
            "description": "How many hours of forecast to return",
        },
    },
    "required": ["latitude", "longitude"],
}
```

**Comment 2: the handler needs the default.** An optional parameter is declared in the schema, while its default is applied in the handler. Replace the indexing with `hours = args.get("hours", 12)`.

**Comment 3: the existing calling code follows the right pattern.** Here `weather_server` is the in-process MCP server returned by `create_sdk_mcp_server`, holding the earlier `get_temperature` tool.

```python
from claude_agent_sdk import query, ClaudeAgentOptions, ResultMessage

async def main():
    options = ClaudeAgentOptions(
        mcp_servers={"weather": weather_server},
        allowed_tools=["mcp__weather__get_temperature"],
    )
    async for message in query(
        prompt="What's the temperature in San Francisco?",
        options=options,
    ):
        if isinstance(message, ResultMessage) and message.subtype == "success":
            print(message.result)
```

The options object carries the server and the pre-approved tool, and the loop prints the result of a successful `ResultMessage`. Once the new tool joins the server's `tools` list, add `mcp__weather__get_precipitation_chance` to `allowed_tools` to pre-approve it too.